Beta headers in Claude Managed Agents are assigned by endpoint. Calls to memory stores, the beta collections of text documents that persist across sessions, go with `agent-memory-2026-07-22`. Session endpoints go with `managed-agents-2026-04-01`, and attaching a memory store to a session counts as a session endpoint. Amazon Bedrock breaks the split: memory store requests there also take `managed-agents-2026-04-01`, and `agent-memory-2026-07-22` should never be sent. On the other platforms, putting both headers on one memory store request returns a `400` error.